A maintenance planner opens a dashboard published an hour ago and asks whether the numbers are also an hour old. They may not be, and the Claude for Manufacturing plugin puts two clocks in the header of a live dashboard to show the difference:

*Updated [timestamp] · data as of [timestamp]*

"Updated" is the publish time of this run. "Data as of" is the newest source the numbers rest on, so it is the clock that answers the planner's question. The wording changes when a run falls back to delivering the page in the conversation. Such a page was not published, so its header reads *Generated [timestamp] · data as of [timestamp]* instead. The first word of the header tells the planner whether the page was published.